**Q: My team lead wants a scoring pipeline for our Claude prompt. What's the tradeoff compared with just trying it by hand?**

You pay more at the start and get much more confidence in return. An evaluation pipeline runs your prompt through automated testing and scores it, and you then iterate on the prompt using that objective data. Doing this takes more work and more cost upfront than testing manually once or a few times.

What you gain is a far better basis for trusting the prompt's reliability. Manual testing is cheaper on day one, but a single test risks production breakage on unexpected inputs, and a few tests with small tweaks still miss user behavior you did not consider.